While typing out request and response structs for a wholesale bakery's ordering assistant, a developer puts `next_page` in the request struct and `page` in the response struct. The names look alike, but they are on the wrong sides.

In the Claude API's `page` cursor scheme, the client sends three query parameters:

- `limit`: the most items to return per page
- `page`: an opaque cursor taken from an earlier response
- `order`: `asc` or `desc`, on list endpoints that support sorting

The API returns two fields:

- `next_page`: the cursor for the following page, `null` once no results remain
- `prev_page`: the cursor for the preceding page, `null` on the first page

Both response fields must be nullable in the structs. `prev_page` also belongs only in the struct for `GET /v1/sessions`, part of the beta Sessions API, because no other endpoint returns it.